Teams that want the decks, designs and prototypes they make with Claude to begin from their own colors, type and components need a way to teach Claude their brand. They do it by recording the company's design decisions a single time, in a form that people and software can both reuse, and then sharing that record with the organization. Claude calls this a design system, a beta feature for Pro, Max, Ultra, Team and Enterprise plans that is unavailable on Free.